A freelancer is adding Claude-written plant care tips to a garden center's PHP shop. She tries to guess the Composer package name from the GitHub address, types `anthropics/anthropic-sdk-php`, and realizes she may be mixing up two identifiers.

The Anthropic PHP SDK has different names in the two places. On Packagist, the registry of PHP packages used with Composer, it is published as `anthropic-ai/sdk`. On GitHub, the repository is `anthropics/anthropic-sdk-php`, at https://github.com/anthropics/anthropic-sdk-php. The Packagist page is https://packagist.org/packages/anthropic-ai/sdk.

For installation she uses the Packagist name, together with Guzzle, the recommended HTTP client because the SDK configures it for streaming with no additional setup:

```bash
composer require "anthropic-ai/sdk" "guzzlehttp/guzzle:^7"
```

The shop must run PHP 8.1.0 or higher. When she wants to read the SDK's code, she opens the GitHub repository.